The `aud` claim of a client assertion has a fixed requirement in Sign in with Claude, the Claude Platform beta: it must equal the **Expected audience** listed on your app's **Client authentication** tab. The client assertion is the credential your back end presents to `auth.claude.com`. It is a JSON Web Token (JWT) with a short lifetime, and your own identity provider issues it.